Tomás, a data analyst, has just installed a colleague's Claude Code plugin that is supposed to connect to their database. He can't tell whether the connection exists or what actions it offers.

He can find out by typing one command in Claude Code:

```
/mcp
```

The `/mcp` command shows all MCP servers, including those provided by plugins. MCP, the Model Context Protocol, is how plugins expose external services as tools. The `mcp-integration` skill in the plugin-dev plugin (anthropics/claude-plugins-official) relies on this command in two ways. During local testing, it says to run `/mcp` to verify that the plugin's server appears. When tools seem to be missing, it says to run `/mcp` to see which tools are available. Tomás can check both the server and its tools from that output.